A graduate student, Elias, finished a conference slide design in Canva and showed it to his labmates. One said it looked fine and another said something felt off. He has one evening left and needs to know what to change and what to change first.

The Canva Design Skills - Automations.app plugin, made by Automations.app and listed in the Claude marketplace, includes a skill named canva-design-review. Its stated purpose is to "Review a Canva design with specific, prioritized and actionable feedback." Each of the three qualities meets part of Elias's problem. Specific feedback replaces a vague "something felt off." Prioritized feedback tells him what matters most when time is short. Actionable feedback is the kind he can act on. To use the skill, he adds the plugin through Add to Claude on its marketplace page.